**Is there a map of how the Claude Java library is laid out?**

*First week with it. I keep guessing at imports and would like the big picture once.*

Every type in the Claude API Java SDK lives under `com.anthropic`, grouped by purpose:

| Package | What it holds |
|---|---|
| `com.anthropic.client`, `com.anthropic.client.okhttp` | Client classes |
| `com.anthropic.models.messages` | Non-beta request and response types |
| `com.anthropic.models.messages.batches` | Batch API types |
| `com.anthropic.models.beta` | Beta-flag constants |
| `com.anthropic.models.beta.messages` | Beta-endpoint types |
| `com.anthropic.core` | JSON types such as `JsonValue` |
| `com.anthropic.errors` | Typed exceptions |

The split you'll meet most often is between the two message packages. Calls through `client.messages()` use `com.anthropic.models.messages`, while calls through `client.beta().messages()` use `com.anthropic.models.beta.messages`.